Fantasy football managers ask a Claude API assistant to compare five players, and the answer is slow because Claude looks up one player, waits, and then looks up the next. The lookups are independent and could run side by side. In the app's code, each lookup's output goes back to Claude as its own message.

When Claude calls tools sequentially although parallel calls would be better, the likely cause is how the message history is formatted. A `tool_result` block carries the output of a tool call back to Claude. For parallel tool use, send multiple `tool_result` blocks in one user message, not one per turn. So when Claude requests stats for several players in a single response, the app runs those lookups, collects their outputs, and returns all the `tool_result` blocks together in a single user message.